The Claude Opus 5.6 migration guide lists what to change in an application that is moving off Claude Opus 4.5 (`claude-opus-4-5-20251101`), a deprecated model. Its usefulness extends past Claude Opus 5.6 (`claude-opus-5-6`): most of the listed changes also apply to Claude Opus 5.5 (`claude-opus-5-5`), the other recommended replacement. For how the two models differ, Anthropic points to "What's new in Claude Opus 5.6".